The status of Claude for Foundation Models on the Claude API is beta. This Swift package, which supplies Claude to Apple's Foundation Models framework, is built against the framework's server-side language model API, an API that arrived with the OS 27 betas. While the beta lasts, the APIs might change, so code written against them today may need revision.